A compliance officer at a payments company spends her mornings checking who new customers are and whether the businesses signing up are what they claim to be. Her firm already uses Sumsub for this, and she wants to handle the same work from a Claude conversation.

The Claude marketplace on claude.com has a Sumsub listing, under the tagline "Verify identities, businesses, and prevent fraud". Its description opens with the line "Bring your compliance operations into Claude." The integration does this by connecting to the user's Sumsub account, so the work she does in Claude draws on the account that her company holds. To begin, she opens the listing at claude.com/marketplace/plugins/sumsub and chooses "Add to Claude", which opens in a new tab.